Before hunting for whatever is invalidating a Claude API prompt cache, rule out two situations where there is nothing to repair. If each request consists largely of content that no other request shares, caching cannot apply to it. If the misses arise from batch requests running concurrently, they are a side effect of that concurrency. Only when both are excluded do weak cache reads indicate a cache-breaker worth tracking down.